**`sshHostAllowlist` entries in Claude Desktop**

`sshHostAllowlist` is the setting that lists the hosts a device may reach in Claude Desktop SSH remote sessions. To allow a host, add the `HostName` that the device's `~/.ssh/config` file resolves that host to. Listing only the alias isn't sufficient: such an entry doesn't allow the host, and the user still gets the card "Your organization doesn't allow this SSH connection".